**Schema, prompt, response: how long does each stay?**

Of the three, the JSON schema is the one cached: it's held for optimization for as long as 24 hours after its most recent use. The prompt and response don't outlast the API response, with exceptions for legal compliance, combating misuse, and a model's own data retention requirements. These terms make up the qualified zero data retention (ZDR) eligibility of Claude structured outputs on `/v1/messages`, under which Covered Models face restrictions.